An operator who wants work statistics for a Claude Managed Agents environment on Claude Platform on AWS calls `GET /v1/environments/{id}/work/stats`. The permission that allows this call also lets the operator fetch the environment at `GET /v1/environments/{id}`, see its work at `GET /v1/environments/{id}/work` and open a single work item at `GET /v1/environments/{id}/work/{work_id}`. It stops short of polling the environment for work, even though polling also uses `GET`. The AWS IAM action behind those four reads is `GetEnvironment`.